**Decision guide: does the text editor tool fit this project?**

Three questions settle whether to adopt the text editor tool, the Anthropic-schema tool on Claude Platform for working with text files.

**Do you want edits or advice?** Choose the tool when Claude should view, create and modify files directly instead of merely recommending changes. Good matches include fixing bugs from syntax slips to logic errors, refactoring for better structure, readability or performance, adding docstrings, comments or a README, and generating unit tests from an analysis of existing code.

**Where do you call Claude?** The tool has stable status on each of these platforms:

- Claude API
- Amazon Bedrock, including bedrock-runtime
- Claude Platform on AWS
- Claude Models on Google Cloud, in both the Anthropic managed and the Google managed form
- Microsoft Foundry

It is also eligible for zero data retention (ZDR), subject to restrictions that apply to Covered Models.

**Which model do you use?** The supported models, grouped by family, are:

- Fable: `claude-fable-5-2`, `claude-fable-5-1`, `claude-fable-5`
- Mythos: `claude-mythos-5-2`, `claude-mythos-5-1`, `claude-mythos-5`, `claude-mythos-preview`
- Opus: `claude-opus-5-6`, `claude-opus-5-5`, `claude-opus-5`, `claude-opus-4-8`, `claude-opus-4-7`, `claude-opus-4-6`, `claude-opus-4-5-20251101`
- Sonnet: `claude-sonnet-5-6`, `claude-sonnet-5-5`, `claude-sonnet-5`, `claude-sonnet-4-6`
- Haiku: `claude-haiku-5-5`, `claude-haiku-4-5-20251001`

A team that wants automated test writing with `claude-sonnet-5-6`, for instance, has a matching use case and a supported model. A team that only wants written review comments, with files left untouched, has no need for the editing commands.